# Support thread: the same marketplace ID gives an empty list and a 404

**Reported:** "We use the Plugins API in our Claude Enterprise organization with an Enterprise Admin API key. `GET /v1/organizations/plugins` with our `marketplace_id` succeeds and returns nothing, so the ID seemed fine. `POST /v1/organizations/plugins` with that ID returns `404`. Which one is wrong?"

**Reply:** Neither. The two operations share a path but treat an unknown ID differently. `GET` lists plugins under the `read:plugins` scope, and `POST` creates an organization-owned plugin under `write:plugins`.

On `GET`, `marketplace_id` is a filter. A value that matches nothing in your organization yields an empty page and no error. `owner_user_id` behaves identically: it takes a `user_`-prefixed ID and finds a member's plugins even after that member leaves, but an ID that matches nothing also comes back empty. Check for other filters too, since `owner_type`, `marketplace_id`, `owner_user_id` and the `created_at` bounds (RFC 3339 timestamps) combine with AND. Unfiltered, the list spans organization and personal marketplaces in descending `created_at` order.

On `POST`, `marketplace_id` is the destination, and `404` means it is not a marketplace of your organization. Copy the right ID from `GET /v1/organizations/plugin_marketplaces`.

**Follow-up:** "Will any ID from that list work?"

**Reply:** Only an organization-owned `manual` marketplace can receive the upload. A member's personal marketplace is refused with `403`. You get `400` from a marketplace synchronized from Git, and also from one that has reached 1,000 plugins. For a `400`, choose another `manual` marketplace or change the repository instead.